**Federating an issuer with no outbound key fetch**

A self-managed Kubernetes cluster with a cluster-internal issuer URL, an air-gapped environment, or a team wanting explicit control of key rotation can register public keys directly with Claude Platform's Workload Identity Federation. Anthropic then fetches nothing, and `issuer_url` matters only as the value checked against the JWT's `iss`. Copy the JWK objects in the JWKS document's `keys` array, leaving out the object that wraps it. The `jwks` mode for this is `inline`:

```json
{ "type": "inline", "keys": [...] }
```